The tax-season-organizer skill in Anthropic's Small Business plugin has a table of business types showing how income is taxed and whether self-employment (SE) tax applies. For a sole proprietor or single-member LLC, income goes on Schedule C and into the personal 1040, and SE tax applies. For a partnership or multi-member LLC, income passes through Schedule K-1 into the personal 1040, and SE tax applies on earned income.